**Q: Which plugins accept a new version over the API? Some of ours come from a Git repo, some were made by employees, and some belong to the company.**

Only company-owned plugins outside Git sync qualify. In the Claude Enterprise Plugins API, `POST /v1/organizations/plugins/{plugin_id}/versions` adds a version to an organization-owned plugin in a `manual` marketplace and returns the new version object. It requires an Enterprise Admin API key with the `write:plugins` scope.

Your other two groups are rejected:

- A plugin that a member owns returns `403`.
- A plugin in a marketplace synchronized from Git returns `400`. To ship a change to one of those, change the repository instead.

The plugin object's `owner` field shows ownership; for a company plugin it reads `{ "type": "organization" }`.